# Questions developers ask before shipping compaction with preserved thinking

These answers cover Claude API on-demand compaction (beta) on models with preserved thinking, when recent turns are kept after the compaction block and their thinking blocks are sent back.

**My compaction call returned a summary. Is the thinking in my kept turns safe?**
The compaction response carries no verdict on that. You learn the answer from the first request that has the block in place of the summarized messages.

**What does a minimal check look like?**
Start a brief conversation with thinking enabled. Compact the older turns, leaving out at least one turn that contains a thinking block. Send a request whose `messages` hold the compaction block, then the kept turn, then a fresh `user` message, and set `thinking.block_binding.prefix_mismatch_behavior` to `"error"`. A 200 with an empty `input_transformations` array is a pass.

**Can I use different models for different steps?**
Use the same model throughout, and pick one that runs the prefix check, which is the comparison of a sent-back thinking block with the conversation that produced it. When a model can't read a thinking block, it discards the block and raises no error.

**Which model introduced this check?**
Claude Fable 5.1, with model ID `claude-fable-5-1`, is the first to check returned thinking against its conversation.

**Is the compaction beta header enough?**
No. `compact-2026-09-04` covers compaction, while `prefix_mismatch_behavior` needs `thinking-binding-controls-2026-08-01` too. In the Python SDK, pass both to `client.beta.messages.create`:

```python
betas=["compact-2026-09-04", "thinking-binding-controls-2026-08-01"]
```

**Does `block_binding` work with every thinking setting?**
On Claude Sonnet 5.5 and Claude Haiku 5.5 it requires `thinking: {"type": "adaptive"}`.